**Our plugin lives in a private repo, and most of our sales and support staff don't have GitHub accounts. Don't I have to give them all repo access before they can use it in Claude chat?**

No. When you roll out a plugin through organization settings on claude.ai, on a Team or Enterprise plan, members need no access to its repository. Organization sync, the process that brings the plugin from your repository to claude.ai, reads the repository through your organization's GitHub or GitLab connection. Your sales and support staff receive the plugin on their claude.ai accounts. The other rollout route, Claude Code managed settings, works differently: each developer machine fetches the marketplace itself and uses the Git credentials already on that machine for a private repository.